An agency on Microsoft 365 GCC might expect to pick a US Government option, but GCC uses the commercial Microsoft Entra service, so the correct value is **Commercial**, as it is for most tenants. The choices **US Government GCC-High** and **US Government DoD** are reserved for Microsoft tenants that live in those clouds. All three values belong to the **Azure cloud** field on the Config page's **Microsoft 365** card, which sets up Claude Desktop's Microsoft 365 connector in Claude for Government.